**Q: Can I count `ccr_session_file_added` events to get the exact number of files people attached to Claude Code sessions? Same question for feedback reports.**

Neither count will be exact. In the Compliance API activity feed (`GET /v1/compliance/activities`), `ccr_session_file_added` records a user adding a file to a Claude Code session, but not every file added to a session produces the activity.

`ccr_session_feedback_submitted` has the same limit. It records a user sending Anthropic feedback on a Claude Code session along with part of the session's transcript, or with the ID of a model response in it, and not every such report produces the activity. A missing event therefore does not prove that no file was added or that no feedback was sent.